A slight score increase in exchange for many more tokens is what Anthropic saw on its internal coding evaluations when it ran Claude Fable 5.2 at `xhigh` effort. Because of that tradeoff, a measured improvement should come before adoption. If testing shows that your most difficult long-running coding or agentic tasks do better one step above the `high` level, those tasks are the ones to run at `xhigh`.